A language-tutoring web app reads Claude API response bodies piece by piece. The team is porting it to `asyncio`, and the ordinary `with` block and `for` loop copied from the blocking version need new syntax.

The feature in use is `.with_streaming_response` in the Anthropic Python SDK, a context manager for streaming the HTTP body yourself. On the `AsyncAnthropic` client, three things change. The block opens with `async with`. The `iter_` methods, namely `.iter_bytes()`, `.iter_text()`, and `.iter_lines()`, are looped over with `async for`. The remaining methods, such as `.read()`, `.text()`, `.json()`, and `.parse()`, are awaited.

```python
from anthropic import AsyncAnthropic

client = AsyncAnthropic()


async def main() -> None:
    async with client.messages.with_streaming_response.create(
        max_tokens=1024,
        messages=[{"role": "user", "content": "Greet me in Spanish"}],
        model="claude-opus-5-6",
    ) as response:
        async for line in response.iter_lines():
            print(line)
```

To get the message object in that block, the app would write `await response.parse()`.